**Q: Trying to predict final settings for this toolset in Claude's MCP connector. What does each tool end up with?**

```json
{
  "type": "mcp_toolset",
  "mcp_server_name": "google-calendar-mcp",
  "default_config": { "defer_loading": true },
  "configs": {
    "search_events": { "enabled": false }
  }
}
```

`search_events` ends up with `enabled: false` and `defer_loading: true`. Every other tool gets `enabled: true` and `defer_loading: true`.

The MCP connector (beta, Messages API) merges values in a fixed order. Tool-specific settings in `configs` rank highest, the set-level `default_config` comes next, and system defaults (`enabled: true`, `defer_loading: false`) fill whatever remains. For `search_events`, `configs` supplies `enabled` and `default_config` supplies `defer_loading`, the flag that keeps a tool's description from being sent initially. The remaining tools take `defer_loading` from `default_config` and `enabled` from the system default.